A game developer's asset script, run by Claude Code in isolation, has to save output to a cache folder, must never overwrite the hand-drawn originals, and should stay out of an obsolete archive. For the release folder, he wants to be consulted first.

Claude Code's `sandbox.filesystem` setting controls which paths sandboxed commands can read and write. The sandbox isolates Bash commands on macOS, Linux and WSL2. Each of his wishes maps to one key:

- `sandbox.filesystem.allowWrite` adds writable paths, so the cache folder goes here.
- `sandbox.filesystem.denyWrite` blocks writing to specific paths, which protects the originals.
- `sandbox.filesystem.denyRead` blocks reading specific paths, which covers the archive.
- `sandbox.filesystem.ask` lists paths to approve before sandboxed commands use them, which suits the release folder.

These keys are accepted in any settings file: `~/.claude/settings.json`, `.claude/settings.json`, `.claude/settings.local.json` or managed settings.